Managing close, reconciling accounts and supporting audits are accounting tasks that a Claude plugin from Anthropic addresses, together with journal entry prep, financial statements and variance analysis. It links to BigQuery, Databricks and Snowflake, and to Microsoft 365 and Slack, through connectors. Within anthropics/knowledge-work-plugins on GitHub, this is the finance plugin.